Coming from batch systems, an engineer at an insurance-quoting company models agent work as a job: submit it, wait, collect the result. Her wrapper class has one `run()` method, and it fits badly once brokers want to add details over several turns.

Claude Managed Agents (beta) splits the roles differently. A session, which is an agent instance within an environment, acts as a state machine that tracks progress through statuses such as `running` and idle. It also keeps conversation history across multiple interactions. Events drive the actual execution, so a session created without any events does no work.

Her wrapper maps better to two operations. One creates the session with the Python SDK's `client.beta.sessions.create`. The other sends events, such as a `user.message`, with `client.beta.sessions.events.send`. A broker's later detail goes to the same session as another event, and the session event stream carries the agent's responses.